**Q: Anthropic's example `code-reviewer` subagent for Claude Code has no Edit or Write tool, so it's read-only and can't touch my files, correct?**

Not correct. It can change files through Bash, which is in its tool list. These are the relevant frontmatter lines:

```yaml
name: code-reviewer
tools: Read, Grep, Glob, Bash
model: inherit
```

Leaving out Edit and Write therefore doesn't make this subagent read-only.

Its instructions are aimed at review: run git diff to see recent changes, focus on the modified files, and begin reviewing immediately. It then organizes feedback by priority into critical issues (must fix), warnings (should fix), and suggestions (consider improving), with specific examples of how to fix the issues.